**Does the Fireflies connector for Claude list tools for users, channels or Fred, and how many are named for Fred?**

It lists tools for all three. The Fireflies connector's Claude marketplace listing has three tools with "user" in the name: `fireflies_get_user`, `fireflies_get_usergroups` and `fireflies_get_user_contacts`. Two have "channel" in the name: `fireflies_list_channels` and `fireflies_get_channel`. The list also includes `fireflies_get_rule_executions`. For Fred, the Fireflies AI assistant that comes with the connector, the list shows `fred_session_create`, which is the one listed tool with a `fred_` prefix. Every other tool on the list starts with `fireflies_`.